To keep deliverables safe during a long Claude Tag task in Slack, tell Claude to push branches and post drafts while the work is still running. Anything pushed, posted, or opened as a PR is held by the external system and lasts through quiet stretches. The channel's memory lasts too, and so do the conversation and its context while the session is kept. What disappears is any file stored nowhere except the sandbox, the computer Claude uses for commands and working files. Claude can rebuild such files on request.